**`ant beta:memory-stores:memories` and its Java, PHP and Rust equivalents**

`ant beta:memory-stores:memories` is the `ant` CLI command group for memories in Claude Managed Agents memory stores, a beta feature that persists agent knowledge across sessions. Following it with `create`, `update` or `retrieve` adds, modifies or fetches a memory. Three SDKs use the same verbs as method names:

- Java: `client.beta().memoryStores().memories().create()`, `.update()`, `.retrieve()`
- PHP: `$client->beta->memoryStores->memories->create()`, `->update()`, `->retrieve()`
- Rust: `client.beta().memory_stores().memories().create()`, `.update()`, `.retrieve()`